**Manual captions and live transcription in the Windows Zoom Meeting SDK**

Manual closed captions, typed by someone whom the host assigns, and live transcription, which is automatic speech-to-text, are separate features. The captions guide in the Zoom plugin (anthropics/knowledge-work-plugins) tells developers to enable the one they need and cautions that most enable/disable operations require host privileges. Each feature has its own calls on `IClosedCaptionController`, shown here as `g_captionController`.

```cpp
// Manual captions
err = g_captionController->EnableCaptions(true);
err = g_captionController->EnableMeetingManualCaption(true);

// Live transcription
err = g_captionController->StartLiveTranscription();
```